**Q: I route Claude's tool calls with a simple switch on `name`. Any reason that won't hold up with the computer use toolset?**

Two reasons. With `computer_toolset_20260801`, dispatch on the pair (`toolset_name`, `name`), because `toolset_name` is what identifies a `tool_use` block as a computer action. Each action, such as `screenshot` or `wait`, is a member tool, and its blocks carry `"toolset_name": "computer"`.

First, names can collide. A custom tool in the same request is allowed to share a member's name, so a switch on `name` alone could send a call for your own `wait` tool to the desktop handler. Second, a later toolset version can add members.

Check that `toolset_name` is `"computer"`, then choose the handler by `name`. For a member you don't implement, return a `tool_result` with `is_error: true`.